Marta plans weddings and likes cheerful file names with an ampersand between the couple's names and a heart emoji at the end. After an update, a seating chart that Claude saved for her arrived in her folder with underscores where those symbols should have been, and she assumed that something had broken.

The underscores were intended. Claude Desktop v18.35363.2 (2026-12-04) changed how files are named in downloads and automatic saves that skip the save dialog, the window that asks where to put a file. In those saves, characters such as ampersands, quotes and emoji in the file name are replaced with underscores. When Marta searches for such a file, she should look for the words in its name, like the couple's names, and expect an underscore wherever one of those characters stood.